# Send mode and receive mode compared

Anthropic's anthropics/claude-for-legal repository includes an IP Counsel (`ip-legal`) plugin whose cease-desist skill works on both sides of a cease-and-desist (C&D) letter. The two modes differ in who is acting, what steps Claude is told to take, and who reads the result.

| | Send mode | Receive mode |
|---|---|---|
| Command | `/ip-legal:cease-desist --send` | `/ip-legal:cease-desist --receive` |
| User's position | Asserting a right | Defending against a letter |
| Main output | A C&D calibrated to the user's enforcement posture | A structured options memo with a recommendation |
| Header on the main output | None on the outgoing letter | Work-product header kept |

**Steps.** Send mode moves from the right, conduct, relationship and demand through calibration and drafting to a pre-delivery gate. Receive mode begins with Claude asking for the incoming letter, as a file path or as pasted text. Claude is then to assess the letter, identify exposure, present options and write the triage memo, and to route to matter creation if that is warranted.

**The header.** The marking in question reads `PRIVILEGED & CONFIDENTIAL — ATTORNEY WORK PRODUCT`. An outgoing C&D is an external deliverable that goes to the counterparty, so the skill says to leave the header off it. Three internal documents keep it: the internal draft, the pre-send brief and the triage memo. A send-mode run therefore involves both kinds of document, with marked internal papers and an unmarked letter.